**Q: I assume a launch-review plugin ignores funding and investors, since those aren't product issues. Does product-legal's setup leave them out?**

It includes them. Part 1 of the `cold-start-interview` skill, part of the product-legal plugin in Anthropic's anthropics/claude-for-legal repository, asks about company stage and funding posture. The stage options are pre-seed, Series A-D, pre-IPO, post-IPO / public, PE-owned (owned by private equity) or other. A second question asks about investor-driven risk overlays that affect how you calibrate risk. The examples given are board reporting, D&O (directors and officers) constraints, and public-company disclosure gating.